**`permissions.blockWritesOutsideWorkingDirectories`**

`permissions.blockWritesOutsideWorkingDirectories` is a Claude Code setting, available in v2.1.314 or later. Set to `true`, it makes the `Write`, `Edit`, and `NotebookEdit` tools refuse writes outside the session's working directories in every permission mode, including `bypassPermissions`. Some of Claude Code's own files, such as plan files, are excepted. Shell commands, MCP tools, and the programs that hooks run are not limited by the key. To control where shell commands write, use sandboxing.